**Claude Sonnet 5 at `low` as the bigger cost lever**

Claude Sonnet 5 at `low` effort delivered most of the saving in Anthropic's first tau2-bench retail search with the Claude API skill's `hillclimb` command. The baseline was Claude Opus 5 at default effort, $0.142 USD a task.

| Configuration | Cost per task | Saving |
| --- | --- | --- |
| Claude Opus 5, `low` | $0.119 USD | 17% |
| Claude Sonnet 5, `low` | $0.055 USD | 61% |

The Claude Sonnet 5 step passed 75.4% of held-out tasks. Both are earlier models.